Why would an MCP tunnel in Claude Enterprise need OAuth on each MCP server because of a network proxy? After the tunnel client's image is made to trust a forward proxy's certificate authority (CA), that proxy gains the ability to send the servers requests of its own. The same configuration also calls for WebSocket settings on the proxy, and it is unsuitable unless the proxy is trusted with the setup and connect tokens alike. These conditions belong to the inspection choice named "Inspect all connections."